**Q: My plugin calls an MCP server, and I'd like every eval case to use fake responses from it. How is that laid out?**

Put suite-wide MCP mocks for Claude Code's `claude plugin eval` in the optional `evals/mocks/` directory, with one subdirectory per server:

```text
evals/mocks/<server>/
├── <tool>.md      # one mocked tool
├── _server.md     # optional
├── _tools.json    # optional
└── fixtures/
```

Each `<tool>.md` mocks one tool, and its body is the tool result. `_server.md` defines a single agent that answers several tools. `_tools.json` is a saved `tools/list` response that supplies real descriptions and schemas. `fixtures/` holds files that you insert with `{{file:fixtures/...}}`. For mocks that apply to just one case, use a `mocks/` directory with the same layout inside that case.